**Streaming, chunked transfer and presigned upload URLs in MCP**

Streaming a file, sending it by chunked transfer, or using a presigned upload URL are options that may be studied for file uploads in the Model Context Protocol (MCP). Their timing is open: they could appear in the initial specification proposal (SEP) or in a follow-up. No charter constraint settles that question, because the choice rests with the MCP File Uploads Working Group itself.